From the second turn onward, a Java application using cache diagnostics on the Claude API keeps each response so that the next request can cite its id. The Anthropic Java SDK takes that id through `previousMessageId` on the `DiagnosticsParam` builder, where the first turn had passed `(String) null`.

```java
DiagnosticsParam.builder().previousMessageId(previous.id()).build()
```

Caching itself is indicated on the content: the cached block carries a `CacheControlEphemeral` marker. No beta endpoint is involved.